**Q: We set static headers on two upstreams in the Claude apps gateway. Which calls get them, and when a request fails over, does it carry both sets?**

It carries one set. A request that failed over from another upstream is sent with only the `headers:` of the upstream now receiving it.

As for which calls are covered, the gateway attaches an upstream's `headers:` to `/v1/messages` requests on any provider, streaming or not. It also attaches them to `/v1/messages/count_tokens` when the provider is anything other than `bedrock`. Amazon Bedrock's `CountTokens` call and the Workload Identity Federation token exchange go out without them. The `headers:` map in `gateway.yaml` requires Claude Code v2.1.277 or later on every gateway replica.